**Slack and PagerDuty connectors for a postmortem**

The Slack and PagerDuty connectors supply the evidence for an incident postmortem in Claude Cowork. Slack lets Claude read the incident channel end to end and pull every timestamp, decision, and status update. PagerDuty provides the alert timeline, who was paged, and when the incident was acknowledged and resolved. Each tool Claude should use needs its own connector, and the user controls permissions and access.